Everything runs fine for Oleg, a developer at a health insurer with Anthropic's Business Associate Agreement (BAA) in place. He gets Claude's coding help inside his editor, and his team is thinking about routing traffic through an internal proxy or the company's cloud provider. He takes the fact that it works as a sign of coverage.

These setups are available but not covered under the BAA. That status applies to the Claude Code extensions for VS Code and JetBrains, to Claude Code through an LLM gateway or a custom base URL, and to Claude Code through Amazon Bedrock, Google Cloud's Agent Platform or Microsoft Foundry. The eligible Claude Enterprise options are the terminal via Enterprise sign-in and the Code tab of Claude Desktop. Either one needs the HIPAA configuration applied or zero data retention enabled, which is for qualified accounts.